Adding an instruction like "extract every stated relationship, even minor ones" to a knowledge graph extraction prompt aims at higher recall, and the price is lower precision. The motive for such tuning is an extractor that leans conservative, returning a smaller set of high-confidence edges between entities instead of covering everything. Anthropic's claude-cookbooks knowledge graph evaluation README makes this observation beside its `claude-haiku-4-5` baseline, where it labels recall on relations "the hard number".